Termination of the model × effort cost search, the eval-driven walk over Claude model tiers and effort levels, takes two conditions together. First, no unprobed cell (tier and effort pair) projects under c*, the cost of the incumbent, which is the promoted cell that cleared the quality floor. Second, the extension trigger is quiet, meaning that nothing calls for probing the low-effort cell of the tier held above the grid. The incumbent is then the answer.